# Worked example: one request through the self-hosted Agent Proxy

This example follows a single outbound request in a Claude Code setup that uses the self-hosted Agent Proxy with default settings. The request comes from a session, the Claude Code process that does the work and runs as the runner's user. Its queue and transcript are held by Anthropic.

```http
POST /v1/items?page=2 HTTP/1.1
Host: api.example.com
Authorization: Bearer abc123
X-Api-Key: key456
Cookie: theme=dark

{"name": "widget"}
```

**Step 1: the check.** Before forwarding anything, the proxy sends Anthropic a check, which is a description of the request.

| Part of the request | In the check? |
| :- | :- |
| Method, host, path | Yes |
| `page=2` | Yes, by default |
| `key456` and `theme=dark` | Yes, by default |
| `Bearer abc123` | No, the `Authorization` value is omitted |
| The JSON body | Not today |

The check also carries the session's credential. If that credential works only through the proxy, the check carries the Anthropic token that the proxy keeps for it instead.

**Step 2: the answer.** Anthropic replies to the check. The reply can include secrets and tokens from credentials saved in your organization's settings, which Anthropic stores.

**Step 3: the forward.** If the request is allowed, the proxy forwards it from your network. The proxy is also the part that adds your services' credentials to a session's requests. Today the body moves directly between the proxy and `api.example.com`.

Two cases change step 3. Relayed GitHub traffic carries its body through Anthropic, and a request to an Anthropic host reaches Anthropic or the provider that serves the site, body included.